An internal cost report for a chain of music schools needs to join three things: application logs of Claude API calls, weekly usage totals, and a list of keys. The analyst currently joins them on project names typed by hand.

A workspace ID makes a reliable join value. Log the `anthropic-workspace-id` response header, the `wrkspc_`-prefixed ID of the workspace that a request's credential resolved to, then match it against two fields:

- `workspace_id` in Usage and Cost Analytics API rows.
- `scope` on Developer API keys in the Admin API, which holds the ID of the workspace a key is scoped to.

The default workspace needs no special case in these two fields, because both carry its own ID. The legacy Usage and Cost API reports differ: they show `null` as the default workspace's `workspace_id`. Also allow for log rows with no header, such as 401 errors.